As a beta feature, client-side fallback in the Claude SDKs acts on one group of calls: the SDK's beta Messages methods. Client-side fallback is the middleware that retries a refused request on another model. In Python, those methods sit under `client.beta.messages`, with `client.beta.messages.create` for a regular request and `client.beta.messages.stream` for a streamed one.

```python
response = client.beta.messages.create(
    model="claude-opus-5-5",
    max_tokens=1024,
    messages=[{"role": "user", "content": "How do I prevent buffer overflows in C?"}],
)
```

The `client` in this call is an `Anthropic` client that was created with the fallback middleware.